**Q: For an OAuth credential to an MCP server, I believe the Anthropic Terraform provider won't always report when the token expires. Is that so, and what else does it expose?**

That is so. The `anthropic_beta_vault_credentials` data source in the public-beta `anthropics/anthropic` provider lists a vault's credentials, and OAuth details appear under `items.auth.mcp_oauth`. There, `expires_at` gives the time the credential's access token expires, in RFC 3339, and it is absent if the expiry isn't known. Two other read-only attributes accompany it. One is `mcp_server_url`, a String marked Sensitive, which holds the URL of the MCP server the credential authenticates against. The other is `refresh`, the refresh token configuration, if the credential supports token refresh.